**Q: Our postmortems live in a doc tool, but I gather claude-tag-oncall always pins its full write-up in the Slack channel anyway. True?**

That is mistaken. When write-ups live elsewhere, in the team's doc tool or the person's own copy, the `incident-postmortem` skill posts only a link and pins nothing. Otherwise, the postmortem is posted and pinned as the incident's final pinned post, and edits go into that one post in place. The write-up itself is a one-screen summary produced after the incident is over for people who weren't there. It covers what happened, impact, timeline, why, fix and follow-ups, plus one chart. In the claude-tag-oncall plugin, a person edits and publishes it.